A QA engineer asked his agent to save a generated test helper, and the run reported a permission error instead of producing the file. He has already looked at the folder's settings in the operating system and found nothing unusual.

For permission errors on file operations, the TypeScript Claude Agent SDK has two places to check. One is the hooks configuration. Hooks intercept tool calls before execution and can deny them; in the SDK's Hello World example, a `PreToolUse` hook only lets `.js` and `.ts` files be written to the `custom_scripts` directory. The other is `allowedTools`, the `query()` option listing the names of the tools that the agent can use. It needs to include the file tools that the task calls for:

```typescript
options: {
  allowedTools: ['Read', 'Write', 'Edit', 'MultiEdit']
}
```

He reviews both, since his helper is a `.ts` file.